Ken, who handles marketing for a family heating business, has a link to a product photo and figures it can go directly into the template's picture field. The finished post shows hills and clouds.

The gotchas file for the social-content-engine skill in Anthropic's small-business plugin says Canva does not error when an autofill image field receives an empty string, a file path, a URL, or a stale or invalid `asset_id`. It silently renders the template's default placeholder graphic, such as a generic landscape, so the design looks "finished" while the hero image is stock art. The file's fix is to upload the photo via `POST /v1/asset-uploads`, poll `GET /v1/asset-uploads/{job_id}` until `status == "success"`, and pass the `asset.id` from the response, not the `job_id`, into the image field. Every image field needs a confirmed `asset.id` before `POST /autofills` is called.